Occasional very slow tasks in a Claude API application call for diagnosis first: the developer examines those tasks and works out the cause of their delay. The reason is that changes which improve the ordinary, typical wait are different from those which improve the outliers. Those outliers are called the slow tail, and a fix has to be matched to that part of the distribution.